**Create credential call on a Claude Tag Bundle timed out. Safe to retry?**

Yes. A Create Bundle Credential request in the beta Claude Tag API can be sent again after a timeout or a 5xx error. If the credential was stored, the repeated request returns 409. The request in question is:

```
POST /v1/organizations/claude_tag/bundles/{bundle_id}/credentials
```

In practice, after a timeout or 5xx leaves you unsure whether the credential was added to the Bundle, you resend the request, and a 409 status tells you that the credential is already stored.